**Claude Tag built an interactive page for us and I want a few edits. Will I end up with a new link to send around? And who can see this thing?**

You keep the link you have. When you reply in the thread with the change you want, Claude Tag updates the page at the same link, so teammates who already have it don't need a replacement.

As for visibility, anyone with access to the channel can open the page. That matches how Claude Tag works in channels generally: the work happens in the open, and everyone in the channel reads whatever Claude posts there.